**Can our developers just override company rules for Claude Code in their own config files?**

*I'm new to administering Claude Code. Everyone has local settings, so how would a company policy ever stick?*

Claude Code handles this with managed settings, which are organization policy values that take precedence over whatever a developer configures locally, apart from a few security-sensitive exceptions. Managed settings decide which tools Claude may use, which commands it may run, which servers it may connect to, and which network destinations it can reach. As the administrator, you have three ways to deliver them: the Claude admin console, your mobile device management (MDM) system, or a file placed on disk on the developer's machine.